A pending request for a higher Claude Enterprise spend limit can be resolved in one of two ways, and each refers to the request by its ID. Turning it down means sending that ID to `POST /v1/organizations/spend_limit_increase_requests/{id}/deny`. Granting it also requires choosing a number, since the member's request contains no requested amount and the admin supplies the new cap. In the Python SDK for the Spend Limits API, granting a cap of 75000 minor units ($750 in USD) is done with `approve`:

```python
client = anthropic.Anthropic()

client.beta.organization.spend_limits.increase_requests.approve(
    "slir_01AbCdEfGhIjKlMnOpQrSt", amount="75000", suppress_notification=True
)
```